**I figured I'd queue zero-token priming calls through Message Batches overnight so tomorrow's prompts are cached. Sound plan?**

It won't work: the Claude API rejects `max_tokens: 0` when it appears inside a Message Batches request. There are two reasons. Cache pre-warming, which is what a zero-token request does, aims to lower time-to-first-token, and that measure doesn't apply to batch processing. Also, an entry written while a batch is processing would likely expire before your follow-up request runs; the default cache lifetime is 5 minutes and the longer option is 1 hour. Send the pre-warm as a regular Messages API call instead, at application startup or on a scheduled interval, and let it finish before real user requests go out.